A shell may treat `#` as the start of a comment, and that affects anyone who launches Claude Code on a pull request by number. The number has to be prefixed with `#`, so wrapping the whole argument in quotation marks keeps it intact on its way to Claude Code:

```bash
claude --worktree "#1234"
```

With the quotes in place, the `--worktree` flag receives `#1234` and Claude Code branches a new worktree from that pull request.